Finding silent failures, reviewing catch blocks and checking error logging are the tasks of silent-failure-hunter. Behavioral test coverage, critical gaps in that coverage and the quality of the tests are examined by pr-test-analyzer. Whether comments match the code, whether comment rot has set in and whether documentation is complete are questions for comment-analyzer. All three agents ship in the PR Review Toolkit plugin of the anthropics/claude-plugins-official repository.